**Q: Drafting the email announcing Claude to our staff. Anything worth linking for people who want to learn more on their own?**

Include Anthropic's course catalog. Anthropic offers self-paced courses that your team members can take on their own time, and Claude Academy recommends sending the catalog with your Claude launch announcement so that everyone has a place to keep learning. You can browse the courses from the "Share Anthropic courses" item on Claude Academy's "Set up and govern Claude" page. Claude Academy lists these courses as a separate step from the structured training that admins run for each cohort, which consists of kickoff sessions, role-specific workshops, and office hours.